Some questions sent to a pest-control company's advice widget come back with no useful answer. The Ruby backend runs on Claude Fable 5.2 (`claude-fable-5-2`), and the logs show `stop_reason` equal to `:refusal` on those calls. The developer had assumed that another model would step in automatically.

That does not happen unless the request asks for it. Refusal fallbacks on the Claude API, which name another model for a refused request, are opt-in, and without them a refused request simply stops. For this reason new `claude-fable-5-2` code should include the server-side `fallbacks` parameter by default. It is a beta feature, sent on the beta messages call with the beta header `server-side-fallback-2026-07-01` and a list such as `fallbacks: [{model: "claude-opus-4-8"}]`. On a provider without server-side support, the Anthropic Ruby SDK's `Anthropic::BetaRefusalFallbackMiddleware` does the retrying instead.